**Q: Zoom Video SDK for Web: what resolutions can I request?**

Five, as listed in the video-rendering guide of the Zoom plugin for Claude. They come from the `VideoQuality` enum, a set of named numeric values that you import from `@zoom/videosdk`:

```typescript
import { VideoQuality } from '@zoom/videosdk';

VideoQuality.Video_90P   // 0 - Thumbnail
VideoQuality.Video_180P  // 1 - Low quality
VideoQuality.Video_360P  // 2 - Standard (recommended default)
VideoQuality.Video_720P  // 3 - HD
VideoQuality.Video_1080P // 4 - Full HD (requires webrtc mode)
```

The numbers run from 0 for the 90P thumbnail up to 4 for 1080P Full HD, with low quality at 1, standard at 2 and HD at 3. The top level carries a condition: `Video_1080P` requires webrtc mode. You pass one of these values as the second argument to `attachVideo()`.